**How do I get plan mode in Claude Managed Agents? I used it in the Agent SDK.**

You build it from two sessions. Plan mode is one of the Claude Agent SDK features that becomes your client's job when you migrate to Claude Managed Agents (beta), where Anthropic runs the agent loop. Start with a session whose only purpose is planning. After it finishes, run a second session that carries out the plan. Both are ordinary sessions, created with `client.beta.sessions.create()` in the Python SDK or `POST /v1/sessions` over HTTP. The sequencing, planning first and execution second, lives in your client code.